**`budget_reached` and `requires_action` in multiagent sessions**

`budget_reached` is the `stop_reason` value that Claude Managed Agents (beta) gives a thread paused by the session budget, the one spending cap shared by every thread of a multiagent session. The pause applies to each thread independently: one agent's thread may already be paused while another is completing the request it had in flight. `requires_action` has priority over it at the session level, meaning that a thread waiting on `requires_action` outranks the cap.